**`BetaToolChoice`**

`BetaToolChoice` states how the model should use the tools provided in a request to the Claude beta Messages API. It has four variants:

```
BetaToolChoice = BetaToolChoiceAuto or BetaToolChoiceAny
  or BetaToolChoiceTool or BetaToolChoiceNone
```

Under auto, the model decides by itself. Under any, it uses any available tool. The tool variant has the model use one specific tool, and none means that no tools are used at all.